**`.claude/approvals.yml`**

`.claude/approvals.yml` is the file that holds a Claude Approvals policy, written as a list of rules. Claude Approvals is a check on GitHub pull requests that reports who still has to approve, in public beta on Team and Enterprise plans. The policy below has a single rule, and that rule asks for two people on every change:

```yaml
# .claude/approvals.yml
version: 1
mode: observe
rules:
  - purpose: "A change takes two people, and Claude doesn't approve."
    paths: ["**"]
    verdict: { claude: comments, seats: 2 }
    advisory: [claude/code_review]
```